**Getting the newest Claude Code, or a version you choose**

Bringing Claude Code up to the latest version takes one command, `claude update`. Choosing which version of the native binary ends up on the machine, or reinstalling that binary, is the job of a separate command that accepts an exact number such as `2.1.118` as well as the keywords `stable` and `latest`. That command is `claude install [version]`:

```bash
claude install 2.1.118
claude install stable
```